Containers have been restarting in a newspaper's cluster during a suspected intrusion, and the platform engineer wants output from before the restarts as well as after. The workload is the Helm install of an MCP tunnel in Claude Enterprise that reaches the editorial archive.

The compromise response saves the logs with this loop:

```bash
for p in false true; do
  (umask 077; kubectl logs -n mcp-tunnel -l app.kubernetes.io/instance=mcp-tunnel --previous=$p \
    --all-containers --prefix --timestamps --tail=-1 --ignore-errors --request-timeout=20s >> ~/tunnel-logs.txt)
done
```

It runs once with `--previous=false` for current container logs and once with `--previous=true` for previous ones, appending both to one file. The `umask 077` setting keeps permissions restrictive, since the file can hold sensitive data. An install under another name uses that name in place of `mcp-tunnel`. The step takes 1 minute at most, and the file is copied to a safe system without delaying the stop of the stack.